An engineer at a water utility has pump readings in her desktop monitoring tool and wants to show them as graphs, some flat and one in three dimensions. She is new to DevExpress WinForms and unsure how the pieces of a graph fit together or how her readings get into it.

The `devexpress-winforms-charts` skill, part of the Dx Winforms plugin that DevExpress publishes in the Claude marketplace, deals with the DevExpress WinForms Chart Control. The class is `DevExpress.XtraCharts.ChartControl`, and it serves both 2D and 3D data visualization. The skill covers the element hierarchy, made up of `ChartControl`, `Diagram`, `Series` and `SeriesView`, which answers her question about the pieces. It also covers data binding, the topic she needs for connecting her pump readings to the chart.